**I do bookkeeping for a few clients. My understanding is that the close packet from Anthropic's Small Business plugin has to list its data sources because outsiders end up reading it. Correct?**

Yes, that is the stated reason. The month-end-prep skill in Anthropic's Small Business plugin notes that the close packet, the document it produces for the month-end close, gets forwarded to accountants and lenders. For that reason the skill requires the packet to say two things: what it was built from and what wasn't available. An accountant or lender who receives the packet can then see which systems were reconciled, such as the ledger, a payment processor or a card platform, and which ones could not be read and are left out of the close.